A trainer at an endowment's investment office is writing a one-page reference card for new staff. She has already covered the benchmark tools in MSCI's add-on for Claude, and a colleague tells her she has missed those labelled "pa", "pci" and "tpm". She needs the exact spellings.

The MSCI Connector's listing in the Claude marketplace includes seven tools with those labels, and every one begins with `get`:

```
get_pa_help
get_pci_user_profiles
get_pci_analysis_context
get_pci_measure_detail
get_tpm_logins
get_tpm_context
get_tpm_transparency_analysis
```

That makes one `pa` tool, three `pci` tools and three `tpm` tools. Two names are easy to mix up on a card: the `pci` group has `get_pci_analysis_context`, while the `tpm` group has the shorter `get_tpm_context`. She copies all seven and adds MSCI's condition that the connector's access to its data and analytics is entitlement-based.